At an engineering services company, several teams put AI agents to work in very different ways. Tomas, the security architect, finds that a generic checklist says little about whether a given use of Claude is acceptable in his organization.

Mint Security is built for that problem. Mint provides contextual runtime security for AI agents, and it uses the Claude Compliance API to apply organization-specific visibility, context, and policy controls to how teams use Claude. The Compliance API lets security platforms monitor Claude activity, and it is available to Claude Enterprise plans and Claude Platform customers.

Tomas's company is on Claude Enterprise, so its Primary Owner must enable the API from Organization settings > API. On that page, "+Create key" under Keys produces an access key; the Primary Owner's key can cover every linked organization. Tomas then follows the Mint Security setup guide to connect the instance.